Delete project and Delete file are the two Compliance API endpoints (Claude Enterprise only) that remove content in the new projects experience, where a project is one ongoing conversation. Delete project takes the project with its remote sessions, its attachments, and the memory that Claude keeps for it, and any running session stops. Delete file takes one attachment, identified by its current ID; export the file first if it must be kept. After either call succeeds, the API no longer returns the deleted item, and the stored content is then erased. Some content can still remain.